**Q: For classifiers I always set temperature to 0 so the labels stay stable. I should do the same with Claude Haiku 5.5, right?**

No. Current Claude models, including Claude Haiku 5.5, do not accept the sampling parameters `temperature`, `top_p`, or `top_k`, so leave all three out of the request.

The insurance ticket classifier in the Claude Cookbook guide "Classification with Claude" keeps sampling at its defaults and gets consistent predictions from a constrained output format. Its prompt asks for only the label between `<category>` tags, and a stop sequence ends the reply right after that label. The Python SDK call contains no sampling settings:

```python
response = client.messages.create(
    messages=[{"role": "user", "content": prompt}],
    stop_sequences=["</category>"],
    max_tokens=4096,
    model="claude-haiku-5-5",
)
```